A graduate student researching how nonprofits pick AI vendors asks whether anything beyond output quality shapes the decision. For Adalat AI, a legal-tech nonprofit that builds technology for Indian courts, something did. Co-founder and CTO Arghya Bhattacharya explained in Anthropic's case study: "We chose Claude in part because Anthropic's approach to data handling and privacy aligned with the trust standards we need to maintain with our government and judicial partners." He gave the underlying reason in one line: "In our world, institutional trust compounds slowly and collapses quickly." The student should note the words "in part". Privacy was one factor, and Adalat AI also compared summary quality across multiple models before selecting Claude Sonnet 4.5 and Haiku 4.5.